Farah maintains a fitness app and is still on Xcode 26.4. A teammate has moved to Xcode 27, and Farah wonders whether she must upgrade before Claude can show the app running on a simulated phone. She also plans to check the layout on an iPhone Duo.

For the iOS Simulator pane in Claude Code Desktop, the macOS public beta that streams a simulated device next to the conversation, either Xcode 26.x or Xcode 27 is recommended, and both work. Farah and her teammate can each stay where they are for ordinary testing. The iPhone Duo is different: it calls for Xcode 27.1 or later, along with further requirements beyond the Xcode version, so her 26.4 install is not enough. Testing on an Apple TV or Apple Vision Pro simulator also comes with extra requirements of its own.